Fatima inherits a GitHub repository from a departing colleague and finds a short YAML file she has never seen. She needs to understand each line before changing it:

```yaml
# .claude/approvals.yml
version: 1
mode: observe
rules:
  - purpose: "A change takes two people, and Claude doesn't approve."
    paths: ["**"]
    verdict: { claude: comments, seats: 2 }
    advisory: [claude/code_review]
```

It is a policy for Claude Approvals, the pull request check in public beta for Team and Enterprise plans as part of Claude Ship. `mode: observe` starts it in observe mode, where the check shows what the policy would decide. `purpose` records why the rule exists. `paths` names the matched files, and `"**"` means every file. `seats: 2` asks for two people, one of whom can be the author. `claude: comments` means Claude doesn't approve. `advisory: [claude/code_review]` keeps automatic reviews from Code Review, another Claude Ship agent.